Success or error were the only two outcomes that a climbing gym's developer had in mind when handling the route descriptions Claude writes in bulk. The Message Batches API has others: a request can also be canceled or expired. In the Anthropic Rust SDK, those results are neither `MessageBatchResult::Succeeded` nor `MessageBatchResult::Errored`.

A final arm catches them and reports which kind of result it was:

```rust
let id = line.custom_id;
match line.result {
    MessageBatchResult::Succeeded(result) => println!("[{id}] {:?}", result.message.stop_reason),
    MessageBatchResult::Errored(result) => {
        eprintln!("[{id}] {:?}", anthropic::ErrorEvent::from(&result.error).kind());
    }
    other => eprintln!("[{id}] {}", other.kind()), // canceled or expired
}
```

Each `line` comes from `results.try_next().await?` on the batch's results. Because the log entry pairs `other.kind()` with the request's `custom_id`, the gym can see which climbing routes still lack a description and what happened to their requests.